**What is the Fund Admin plugin for Claude, and what kind of work is it for?**

Fund Admin is a plugin listed in the Claude plugin marketplace at claude.com/marketplace/plugins/fund-admin. It supplies skills for fund administration and finance operations. The listing names six areas of work: general ledger (GL) reconciliation, tracing reconciliation breaks, accruals, roll-forwards, variance commentary and net asset value (NAV) tie-out. Several of these belong to the month-end close, such as the accrual schedule and the commentary on variances. The NAV tie-out concerns the statements that a fund sends to its limited partners. The marketplace page has an "Add to Claude" link for the plugin.